# Code review: a Claude Code gateway onboarding script

The script under review points Claude Code at the team's LLM gateway, a proxy in front of the model provider. The key is gateway-issued and isn't in the format of an Anthropic API key.

```bash
export ANTHROPIC_BASE_URL=https://llm-gateway.example.com
export ANTHROPIC_API_KEY="$GATEWAY_KEY"
claude
```

**Key approval.** Exporting the key isn't enough for interactive use. `ANTHROPIC_API_KEY` needs a one-time approval, and Claude Code silently ignores a key that was declined before. Tell teammates to turn on `Use custom API key` under `/config` if that happens.

**Fast mode.** With this base URL and key format, Claude Code doesn't send the fast mode availability check. Anyone without a cached successful check will see `Fast mode is currently unavailable` from `/fast`. Add `CLAUDE_CODE_SKIP_FAST_MODE_NETWORK_ERRORS=1`.

**Certificates.** The office uses a TLS-inspection proxy. Errors like `Self-signed certificate detected` or `SSL certificate verification failed` can appear even when curl succeeds, because Claude Code's runtime isn't trusting curl's certificate authority. Point `NODE_EXTRA_CA_CERTS` at the CA bundle.

**Feedback.** This key isn't an Anthropic credential, so `/feedback` saves a local archive under `~/.claude/feedback-bundles/` and sends nothing. Someone has to pass that file to the Anthropic account representative or attach it to a support request.

**Model list.** Gateway model names outside Claude Code's built-in list won't show in `/model`. Enable gateway model discovery, which covers IDs containing `claude` or `anthropic`, or add names with the model configuration variables. If a `modelPicker` lineup replaces the built-in options, add the models there, or ask the administrator when managed settings supply it.

Revised script:

```bash
export ANTHROPIC_BASE_URL=https://llm-gateway.example.com
export ANTHROPIC_API_KEY="$GATEWAY_KEY"
export CLAUDE_CODE_SKIP_FAST_MODE_NETWORK_ERRORS=1
export NODE_EXTRA_CA_CERTS=/path/to/ca-bundle.pem
claude
```